Insights delivered in minutes, and a shift in role from helpful assistant to powerful collaborator, are what Anthropic claims for Claude once two particular capabilities come into play. The claim appears on the claude.com page for an on-demand Claude for Work webinar, which says the session will show the transformation. The capabilities that Anthropic credits for it are Research and the Google Workspace integration.